An owner who asks Claude for a cash forecast through Anthropic's small-business plugin receives a summary in chat, a downloadable XLSX workbook, and a separate forecast page on every run. Producing the page does not excuse Claude from writing the chat summary; the instruction is "always, alongside the chat summary — never instead of it". This three-part delivery is specified in Step 6 of the cash-flow-snapshot skill.